# Reference card: the widest platforms for background compaction, family by family

Background compaction (async compaction) lets a Messages API conversation go on while a summary of its earlier messages is produced. It is in beta on every platform that offers it, under the `compact-2026-09-04` beta. This card covers the platforms with the longest model lists.

| Platform | Models | Fable | Mythos | Opus | Sonnet | Haiku |
| --- | --- | --- | --- | --- | --- | --- |
| Claude API | 18 | 5.2, 5.1, 5 | 5.2, 5.1, 5, Preview | 5.6, 5.5, 5, 4.8, 4.7, 4.6 | 5.6, 5.5, 5, 4.6 | 5.5 |
| Claude Models on Google Cloud (Google managed) | 17 | 5.2, 5.1, 5 | 5.2, 5.1, 5 | 5.6, 5.5, 5, 4.8, 4.7, 4.6 | 5.6, 5.5, 5, 4.6 | 5.5 |
| Microsoft Foundry (hosted on Anthropic) | 17 | 5.2, 5.1, 5 | 5.2, 5.1, 5 | 5.6, 5.5, 5, 4.8, 4.7, 4.6 | 5.6, 5.5, 5, 4.6 | 5.5 |
| Amazon Bedrock (bedrock-runtime) | 16 | 5.2, 5.1, 5 | 5.2, 5.1 | 5.6, 5.5, 5, 4.8, 4.7, 4.6 | 5.6, 5.5, 5, 4.6 | 5.5 |
| Claude Platform on AWS | 14 | 5.2, 5.1, 5 | none | 5.6, 5.5, 5, 4.8, 4.7, 4.6 | 5.6, 5.5, 5, 4.6 | 5.5 |

Read down the columns and only one changes. The three Claude Fable models, six Claude Opus models, four Claude Sonnet models and Claude Haiku 5.5 appear in all five rows. The Claude API leads because it carries all four Mythos entries. Google Cloud and Anthropic-hosted Foundry share a single list that omits only Claude Mythos Preview, and Claude Platform on AWS has no Mythos model.

One row carries a delivery condition. On bedrock-runtime the feature is available through the InvokeModel API, and the beta goes in the request body.

Amazon Bedrock and Microsoft Foundry (hosted on Azure) also offer the beta, with shorter lists that this card does not cover.